**How much can an unapproved Linked billing app charge one customer a month?**

Anyone who links to a Linked billing app (Claude Platform OAuth, beta) before it's live has to choose a monthly billing ceiling of $50 USD or lower. That holds when the status reads **Testing**, **In review**, or **Not approved**. Customers of a live app may skip the ceiling or pick an amount with no practical upper bound. This per-customer ceiling is the spend cap, which customers see on the approval page under the label "monthly spend limit."